**Estimating ten requests on a long cached Claude Opus 5.5 conversation**

Some prompt-cache breaks are paid once and some are paid on every request. Take a Messages API conversation of about 101,000 tokens on Claude Opus 5.5, with the 5-minute cache, and estimate the prompt side of ten more requests, ignoring growth from new turns.

The unit prices come from Anthropic's October 20, 2026 test (20,000-token system prompt with a breakpoint, automatic caching, list prices):

| Change | Claude Fable 5.1 | Claude Opus 5.5 | Claude Sonnet 5.5 |
| --- | --- | --- | --- |
| System prompt edit | $1.26 | $0.50 | $0.25 |
| Mid-conversation system message | $0.026 | $0.020 | $0.010 |
| Top-level effort change | $1.02 | $0.41 | $0.20 |
| Per-message effort change | $0.025 | $0.020 | $0.010 |

In that test, the request following an end-of-system-prompt addition, a top-level effort change, or a system message read the new prefix, but a fresh status line at the front of the system prompt rewrote everything again. For Claude Opus 5.5, with a full read at $0.020:

- A new front status line on each request: 10 × $0.50 = $5.00.
- One addition at the end of the system prompt: $0.50 + 9 × $0.020 = $0.68.
- One top-level effort change: $0.41 + 9 × $0.020 = $0.59.
- One 25-token system message: about 10 × $0.020 = $0.20, because it read all cached tokens and wrote only its own text. A 25-token status line ending the newest user turn read and wrote the same way.

Claude Haiku 5.5 was at its long context prices, which applied above 100,000 prompt tokens: $0.063 per system prompt edit, $0.052 per top-level effort change, and $0.005 per read.